**Reading the scope of an exception: ZDR and HIPAA in Claude Managed Agents**

An eligibility rule has two parts that deserve separate attention: what it covers, and what it carves out. Claude Managed Agents, the beta product in which Claude works through tools inside sessions, has two such rules. They reach the same verdict and differ in their carve-outs.

The first rule concerns zero data retention, abbreviated ZDR. Claude Managed Agents is not eligible for it. Sessions are stateful resources, and their transcripts are kept until you delete them. The rule has exactly one exception, which is self-hosted Managed Agents under Legacy ZDR.

The second rule concerns HIPAA. Here too the product is not eligible, and the rule applies to all of its sub-features. The agent toolset, meaning built-in tools such as `bash`, `glob` and `web_search`, is included along with the rest.

| | Zero data retention | HIPAA |
| --- | --- | --- |
| Status | Not eligible | Not eligible |
| Stated exception or scope | Except self-hosted Managed Agents under Legacy ZDR | Applies to all Managed Agents sub-features |

A common reading error is to move the exception from one column to the other. The Legacy ZDR case belongs to the ZDR rule, so it gives no grounds for calling a self-hosted deployment eligible for HIPAA.

Both rules attach to the same endpoints: `/v1/agents`, `/v1/sessions` and `/v1/environments`. For a call to any of the three, the HIPAA answer is "not eligible". The ZDR answer is "not eligible" as well, unless the deployment is self-hosted Managed Agents under Legacy ZDR.